A ski resort's snow-report bot stops at startup with a `TypeError`. The only recent change is a snippet that builds a client from the `httpx` package and hands it to `Anthropic(...)`, so that calls to Claude can pass through the resort's proxy.

The error comes from the package the client was built with. The Anthropic Python SDK sends its requests with `httpx2`, a fork of `httpx` with a compatible API. Its `http_client` argument is the place to customize HTTP behavior, including proxies and transports, but it must receive an `httpx2` client. A client from the separate `httpx` package raises a `TypeError`.

The fix is the SDK's `DefaultHttpxClient`, which is preferred over a raw `httpx2.Client` because it keeps defaults such as timeouts and connection limits:

```python
from anthropic import Anthropic, DefaultHttpxClient

client = Anthropic(
    http_client=DefaultHttpxClient(
        proxy="http://my.test.proxy.example.com",
    ),
)
```